**Q: Security wants Claude Code to never run curl or read .env, let tests run freely, and check with the dev before deleting files. And someone will surely try that skip-permissions flag. Can we enforce all this centrally?**

Yes, through Claude Code managed settings, which user and project settings can't override. Each requirement maps to one setting:

| Setting | Effect | Example |
|---|---|---|
| `permissions.deny` | Blocks tools or commands org-wide | `Bash(curl:*)`, `Read(.env)` |
| `permissions.allow` | Explicitly allows trusted commands | `Bash(npm run test:*)` |
| `permissions.ask` | Requires user approval each time | `Bash(rm:*)` |

For the flag, set `permissions.disableBypassPermissionsMode` to `"disable"`, which prevents use of `--dangerously-skip-permissions`.